**Overnight jobs awaiting a verdict on upgrade day**

A catering company's menu planner kicks off long costing jobs each evening and waits for a verdict on each result. The operator has scheduled an upgrade of self-hosted Claude Managed Agents from 0.16.0 to 0.20.0 for midnight, when several jobs will be unfinished.

Those jobs use outcomes, which a client starts with a `user.define_outcome` event. Outcomes became unavailable in releases after 0.16.0, with two consequences.

The timing has to change: an outcome that's still open when the upgrade happens gets no verdict, so the operator lets the open jobs finish before upgrading.

The client has to change as well: on the new release, `user.define_outcome` returns a `400` error. The planner sends the costing task in a `user.message` event instead.